Someone who already has the older QuickBooks connector in Claude makes the move to the newer setup in two actions: adding a plugin and signing in with an Intuit account. A fresh sign-in is also required for users of QuickBooks Labs. The plugin to add is Intuit QuickBooks, which is offered in the United States for all Claude plans on web and desktop. Team and Enterprise members depend on an Owner or Primary Owner adding the plugin and connector beforehand.